No token request for the Claude API audience can succeed until that audience exists in the Microsoft Entra tenant. It has to be there as an app registration, and the registration needs a service principal. Skipping this step in a Workload Identity Federation setup produces a "resource not found in tenant" failure. Managed identity endpoints report it as `AADSTS50001`, while the code returned by the Entra token endpoint is `AADSTS500011`.